An account director at a small agency starts each week facing thirty client ad accounts. Opening them one at a time takes most of a day, and he needs to decide quickly where his team should look first.

Google Ads and Meta Ads Skills by PaidSync.ai, a plugin in the Claude marketplace, includes `agency-weekly-check` for this routine. According to the listing, the skill triages every client account in one pass and ranks each account. It is meant for an agency or for anyone running many ad accounts, so an in-house manager with a large portfolio could use it too. It works from three inputs: a weekly manager account export, the client targets sheet and a disapproved ads export. The director gathers those three files and gives them to the skill to get all thirty accounts ranked together.